Two things trip up a C# developer adding a long-running chat to a hotel front-desk system. The method that starts a server-held conversation doesn't show up on the client, and there is nothing to put in the message list yet, because the guest hasn't typed anything.

The feature is message threads, a beta part of the Claude Messages API that briefly stores a conversation so that later requests send only new messages. Its C# helper ships in the `Anthropic` SDK 13.2.0 or later. `client.Beta.Messages.Thread(...)` is an extension method in `Anthropic.Helpers.Beta`, which must be in scope for the call to resolve.

`ThreadCreateParams` requires `Messages`, so an empty start passes an empty list, with the other parameters in place of the dots:

```csharp
client.Beta.Messages.Thread(new ThreadCreateParams { ..., Messages = [] })
```

The guest's turns are then sent with `await thread.Send(...)`.